# The certificate Secrets of an MCP tunnel install

Each certificate option for a Claude Enterprise MCP tunnel on Kubernetes pairs one key in the `certificates` block of `values.yaml` with one Secret that you create before deploying. The values file holds the Secret's name and no token. The examples use the install name and namespace `mcp-tunnel`.

**`tunnel-setup`** goes with `setupTokenSecret`. It holds an Owner's setup token under the key `setup-token`, which the setup component uses to add its certificate authority (CA) through the tunnel certificate API (beta). An older Secret of that name is deleted first, and the token is read without being shown:

```bash
kubectl -n mcp-tunnel delete secret tunnel-setup --ignore-not-found
(
  printf 'Setup token: '; read -rs TOKEN; echo
  [ -n "$TOKEN" ] && printf %s "$TOKEN" |
    kubectl -n mcp-tunnel create secret generic tunnel-setup \
      --from-file=setup-token=/dev/stdin
)
```

The confirmation is `secret/tunnel-setup created`.

**`tunnel-ca`** goes with `caSecret` and carries a CA that you made for the tunnel and added to it with an Owner. It contains both the certificate and the key, and it is how the setup component receives them:

```bash
kubectl -n mcp-tunnel create secret generic tunnel-ca \
  --from-file=ca.crt --from-file=ca.key
```

**`tunnel-tls`** goes with `serverCertSecret` and gives the proxy a server certificate that you issued. You create it after the CA has been added to the tunnel with an Owner and the server certificate check has passed:

```bash
kubectl -n mcp-tunnel create secret generic tunnel-tls \
  --from-file=tls.crt --from-file=tls.key
```

The options differ in where the CA key ends up. With `tunnel-ca`, you place it in the namespace. With `tunnel-setup`, the setup component stores its CA in the `mcp-tunnel` Secret. In both cases, read access to the namespace's Secrets exposes the key. With `tunnel-tls`, only the server certificate and its own key enter the cluster.